**Eval-building versus hill-climbing: same job?**

*Our lead uses the two terms interchangeably when talking about our Claude support bot. I suspect they're different stages.*

You're right, they are consecutive stages. Eval-building gives you a way to measure a Claude-powered app. Hill-climbing, the workflow behind `/claude-api hillclimb`, starts at the point where that work finishes. It takes the measurement as given and tries to move a number on it, such as the quality score, cost or latency. The eval stays fixed while the app changes from round to round. For your support bot, the order is to get the eval in place first and then climb against it.